A nonprofit volunteer uses Claude in Chrome to fill in event listings. She has the 1Password browser extension but has never linked 1Password to Claude. Her habit is to turn the extension off by hand before each task so that her vault is safe.

Agentic Mode already covers this. It is a feature of the 1Password browser extension that locks the extension down whenever an AI agent controls the browser, keeping the vault out of reach apart from logins and one-time codes approved for the current task. Agentic Mode is on by default at the extension level. It works even if she hasn't set up 1Password for Claude, the beta integration that lets Claude sign in with stored logins.

She can open the 1Password extension at any time to confirm that Agentic Mode is active or to cancel the current task.